**`claude-fable-5-1` and `claude-mythos-5-1`: launch specifications**

These two model IDs belong to Claude Fable 5.1 and Claude Mythos 5.1, which Anthropic launched on September 1, 2026. The first succeeded Claude Fable 5 for long-running agentic coding, knowledge work, and research. The second was released for Project Glasswing participants. At launch the pair shared these specifications:

- Context window: 1M tokens by default
- Max output: 128k tokens
- Thinking: adaptive thinking, always on
- Price: $10 / $50 USD per MTok (million tokens), unchanged from Claude Fable 5